A quarterly review of Claude Platform spend per project needs several requests, because grouping by project or project tag never spans more than 31 days in one call to the Usage and Cost Analytics API (beta header `analytics-usage-cost-2026-08-24`). Reaching even that maximum takes two conditions. The request must leave other dimensions like `model` out of `group_by[]`, and its `time_bucket_width` must be `1d` or unset. Under those conditions as many as 5 project tags can be grouped at once. Exceeding the day count or the tag count produces a `400` error.